The first `prefix_binding_mismatch` entry in a conversation is the right trigger for a production alert on preserved thinking in the Claude API. The total number of entries is the wrong one. On models such as Claude Haiku 5.5 and Claude Fable 5.1, a thinking block must be replayed after the same system prompt, tools and messages that produced it. A single edit invalidates all later blocks, and a stale block fails again on each request that replays it, so a count overstates the damage.